A high school teacher refreshing his statistics typed "explain how outliers affect a regression line" into Claude.ai. He got a demonstration with the points already loaded, which he could watch, but he had hoped to place and move the points himself.

The fix is in the verbs. Claude reads verbs of interaction in a prompt as a signal to build something that the user manipulates. Phrases such as "mess with," "watch what happens" and "feel why" lead to a blank canvas, an empty plot in the conversation that the user fills and drags around. A plain "explain" tends to produce a pre-loaded demo that the user watches. The teacher can rewrite his request to say that he wants to mess with the data points himself, watch what happens to the line, and feel why an outlier shifts it.